A lab manager is writing a checklist for datasets that students hand to the group's analyst. He already has counts and metadata tables on the list and asks what else is worth including. The scvi-tools data preparation reference in Anthropic's Bio-Research plugin marks two AnnData fields as recommended, though not required. One is `adata.obs["batch"]`, which holds batch or sample identifiers. The other is `adata.var["highly_variable"]`, a boolean mask of highly variable genes (HVGs). Each is used elsewhere in the preparation steps: the mask subsets the data to HVGs, and the batch column is passed as `batch_key` at setup.

```python
adata = adata[:, adata.var['highly_variable']].copy()
scvi.model.SCVI.setup_anndata(adata, layer="counts", batch_key="batch")
```

His checklist can list both fields as optional additions.